A task you hand Claude in a Slack group DM might need something that only your own accounts can reach. In that case Claude can draw on the connectors on your claude.ai account, but it asks you first and proceeds only after you allow it. That permission covers a task you requested, not requests from other people in the conversation. Claude Tag calls these personal connectors, and it applies the same rules to them in group DMs as in channels.